**Does my backend have to relay every MCP call?**

*I've been assuming that in Managed Agents, each time the agent wants to hit GitHub, my server gets the request, runs it and sends the result back. Is that how MCP works there too?*

No. An MCP toolset connects a Managed Agents agent to an external server that implements the Model Context Protocol, and your application stays out of the path. The agent calls the server's tools directly from inside its sandbox. Anthropic proxies each call, the MCP server responds, and the agent continues working. That is the reason to pick an MCP toolset over custom tools when the agent needs to talk to a SaaS API and you don't want every call making a round-trip through your application.